**Bank-facing skills in Orla Finance Ai Recipes**

Orla Finance Ai Recipes is a plugin listed on the Claude marketplace. It packages finance recipes as skills, each one named for the job it does. A skill can take its input in two ways: it works on a file that the user attaches, or it works on live books when the Orla plugin is connected.

Three of the skills deal with a company's bank, and they apply at different moments in that relationship.

The first moment is the opening of an account. The skill orla-recipe-account-opening-pack checks the document pack that a company has put together to open a business bank account. It also serves when the bank runs a periodic review. The skill follows the bank's own list, taking each item in turn, and checks issue dates and expiry dates.

The second moment comes before the bank has raised any question. The skill orla-recipe-bank-eyes-check reads the business's own bank statement as the bank's reviewers might read it. Its result is a list of the payments that a bank may ask about. Next to each payment it gives the document that explains the payment, or the words 'not found'.

The third moment arrives once a question has been put. The skill orla-recipe-bank-request-reply answers a request for information about activity on a business account, whether the request comes from a bank or from a payment provider. Such a request may concern the source of funds, the purpose of a payment, a new beneficiary or supporting documents.